A developer building a translation service keeps most of her infrastructure in `eu-west-1`. She wants to put the Claude safety-data bucket there, and she assumes that model calls will then run there too.

The region is supported, but the assumption is mistaken. For customer-owned storage in Enterprise Frontier Safeguards (EFS), a Claude Platform beta, the Amazon S3 bucket and its KMS key go in one of seven regions: `us-east-1` (recommended), `us-east-2`, `us-west-2`, `eu-central-1`, `eu-west-1`, `ap-northeast-1`, or `ap-southeast-2`.

That choice sets where AWS stores the bucket's objects. It has no effect on where model inference runs or where Anthropic processes your data. She should settle the region before creating anything, because a bucket's region can't be changed afterward.